**Q: My understanding is that once I give Claude a tool for my database, Claude connects to the database and runs the lookup itself. Correct?**

That gets the roles wrong. In the tool use flow between your application and Claude, Claude only asks for the data it needs. The fetching happens in the data retrieval step, and there it is your server, not Claude, that runs the code. Your code calls the external API or queries the database to get the information Claude requested. Afterward, your application sends the result back to Claude so that it can write its answer.